"Do we have to rename everything to end in -ing?" asks an engineer at a weather analytics company. His team's instruction packs for Claude already read like commands, because they mirror the team's command-line tools.

They can stay as they are. The packs are Agent Skills on Claude Platform, each identified by the `name` field in the frontmatter of its `SKILL.md` file. Gerund names (verb + -ing) such as `processing-pdfs` are the suggested form, but two other patterns are acceptable:

- Action-oriented names: `process-pdfs`, `analyze-spreadsheets`
- Noun phrases: `pdf-processing`, `spreadsheet-analysis`

A name like `summarize-forecasts` fits the action-oriented pattern, and `forecast-summaries` would fit the noun-phrase pattern. Whichever style the team picks, the name may contain only lowercase letters, numbers and hyphens, and mixing patterns within one collection of Skills is something to avoid.